MCP (Model Context Protocol) servers can be combined in Claude Code, with several connected together to form a custom workflow that matches specific development needs. One possible setup has a Sentry server to fetch production error details, a Jira server to read ticket requirements, and a Slack server to notify the team when work is complete. Custom servers for a team's own tools and processes can be added alongside these.